**Which kinds of "no" from the Claude API actually cause a fallback to another model?**

Just one: a decline from a safety classifier. You can recognize it as an HTTP 200 response with `stop_reason: "refusal"`. Fallback, which sends the declined request to a different model, isn't set off by the other kinds of decline: Claude saying no in plain text, a 400 validation rejection, or a 429, 529, or 500 error.

Even a classifier refusal isn't always retried. Some refusal categories are excluded, and server-side fallback leaves a refusal in one of those categories without a retry.